A systems administrator copied a block of environment variables from another project into her Claude sessions' setup. Since then, Claude pushes branches but can no longer open pull requests or read CI results.

She runs a Claude Code self-hosted environment (public beta on Team and Enterprise plans). Its runners use Anthropic-managed git, and the image has no GitHub CLI, so sessions depended on the built-in `gh` that Claude Code v2.1.287 or later can provide for `gh api` calls to GitHub's REST API.

The variable to look for is `CLAUDE_CODE_DISABLE_NONESSENTIAL_TRAFFIC`. If the session environment sets it, Claude Code doesn't provide the built-in `gh`, and the session has no `gh`. To have sessions use the built-in `gh`, she must leave that variable out of the session environment. Anthropic still decides per session whether Anthropic-managed git serves `gh`.